True isolation between deployments, with security controls kept consistent, comes from giving each new instance an AWS account of its own, according to one cybersecurity executive. He noted a speed benefit too: "Accessing the service through account-level integration really speeds things up." The executive is William Lowe, CEO of Panther, describing in an Anthropic case study how his company's platform is deployed with Claude in Amazon Bedrock.